**Why a `PostToolUse` hook may see an empty success in Claude Code**

An empty success with no output can reach a `PostToolUse` hook when Claude Code has moved the command to the background. Since 2.1.352 this happens to a command more than a minute old once a subagent has a message. The behavior applies with telemetry off or on Bedrock, Vertex and Foundry; `claude -p` and self-hosted runners are excluded. Setting `CLAUDE_CODE_DISABLE_BACKGROUND_TASKS=1` avoids it, at the cost of disabling every background task.